**Decision guide: does the Resolume Arena MCP Server fit the job?**

Three questions settle whether the Resolume Arena MCP Server suits a given setup. It is the official Resolume MCP server, and it appears among the plugins in the Claude marketplace on claude.com.

**1. Which version of Arena is installed?**
Check this first, because the plugin requires Resolume Arena 7.26 or later. A copy at 7.26 meets the condition, as does anything newer. With an earlier version, the condition is unmet.

**2. Is the task one of building or managing a composition?**
Compositions are what the server is meant for. Compare the task with the operations in its marketplace listing:

| Part of the work | Listed operations |
|---|---|
| Sources | load |
| Effects | apply, remove |
| Layers | add, remove |
| Columns | add, remove |
| Groups | add, remove |

A job such as adding a layer, loading a source and then applying an effect consists entirely of listed operations. So does a cleanup that removes a column, a group and an unwanted effect.

**3. Is natural language the preferred way to give instructions?**
All of these operations are requested through natural language. According to the listing, the server lets AI assistants control Arena in real time, so the person describes the change in words and the assistant carries it out in Arena.

When all three answers line up, the listing's "Add to Claude" link is the place to start.